# Troubleshooting: the usage limit reset, but Claude Code never resumed the task

**Symptom:** A claude.ai usage limit stopped Claude mid-task. You expected Claude Code (v2.1.234 or later) to wait in the session and continue after the reset, but the task stayed where it was.

**Did you type something during the wait?** Claude Code sends your prompt in place of waiting. If that prompt also hits the limit, it remains in the conversation and the wait begins again.

**Did you quit?** Exiting Claude Code ends the wait, and resuming the session later doesn't bring it back.

**Did the conversation change hands?** Each of these ends the wait without continuing the task:

- switching accounts with `/login`
- clearing or rewinding the conversation
- opening another session with `/resume`, or pulling one with `/teleport`
- relaunching with `/tui` or `/restart`
- moving the session to Claude Desktop, a background session, or the cloud

**Was the continuation blocked?** At the reset, Claude Code sends Claude a continuation prompt. If a `UserPromptSubmit` hook blocks that prompt, or something fails before it reaches the model, the wait is over. Claude Code reports that the continuation didn't run, and you continue by sending a prompt yourself.

**Was a wait ever available?** Some sessions never get one. Background sessions and `-p` runs lack the menu row for it. Sessions on API keys, cloud providers, or usage-based billing are metered per request, so no wait is offered there. The same holds for an LLM gateway with no saved claude.ai login, since Claude Code offers the wait only while a saved claude.ai login is the active credential.